**The "Features of Claude" module**

"Features of Claude" is a module in the Claude Academy course "Building with the Claude API." It has eight lessons: Extended thinking, Image support, PDF support, Citations, Prompt caching, Rules of prompt caching, Prompt caching in action, and Code execution and the Files API. A quiz on features of Claude follows them, and the Model Context Protocol module comes next in the course.